A training manager planning an AI rollout assumes that recent graduates will use the tools most and that the leadership will barely touch them. JAKALA's experience, told in Anthropic's case study, ran the other way. Inside the Milan-headquartered data and AI company, which has deployed Claude Enterprise to more than 3,000 employees, the heaviest Claude users turned out to be directors and partners rather than junior staff.

The case study offers a reason. JAKALA's Claude-based agents were absorbing the assembly work, such as gathering data and building reports. The value therefore concentrated where senior expertise has the most impact: client strategy, advisory and direction. This is one company's pattern, but it gives the training manager grounds to question her assumption about who will need attention first.